A scientist stores simulation settings that sometimes include infinity. After a Python-to-TypeScript port, he wants to know how such values should be written out.

In the run1-toml difference report from Anthropic's code-migration-kit-with-claude-code repository, the scratch translation of toml 0.10.2's encoder won this case, with the verdict "native right". Translation A, made from the rulebook, returned `"Infinity"` from `_dump_float(Infinity)`. That is invalid TOML and breaks parity with Python's `inf`; A deferred the problem with a `TODO(port)` marker. Translation B's `formatFloat` emitted `nan`, `inf` and `-inf`, byte-identical to Python's `str(float)` and valid TOML.

The cause was a rulebook gap. Its S2 row mapping int/float to number said nothing about float formatting, `str(float)` versus `String(number)`. The report called this a knowable, closed-form mapping that the rulebook should have carried, and recorded it as Amendment 3.